**How the phrase "professional legal memo with clear sections" steers Claude**

Asking Claude for a "professional legal memo with clear sections" acts as a cue. Claude responds to it with appropriate formality, proper section headings and citation style. Without direction of this kind, Claude's output may default to more casual formatting, so the wording belongs in the prompt whenever a lawyer wants a discovery analysis delivered as a formal memo.